# Questions from a team adopting Claude Code

**How do we ask Claude Code for a feature or a bug fix?**
Plain language is enough. For a feature, Claude Code plans an approach, writes code in as many files as the change spans, and verifies that the result works. For a bug, paste the error message or describe the symptom, and it follows the issue through the codebase to the root cause and implements a fix.

**Where do our conventions go?**
Put them in `CLAUDE.md`, a markdown file in the project root that Claude Code reads when each session starts. Coding standards, architecture decisions, preferred libraries, and review checklists belong there.

**We already maintain an `AGENTS.md` for other coding agents. Can Claude Code use it?**
Yes. Claude Code can read `AGENTS.md` in place of a `CLAUDE.md`.

**Can everyone share one deployment procedure?**
Create a skill. Skills package repeatable workflows for a team to share, such as `/deploy-staging` or `/review-pr`.

**Our designs are in Google Drive and our tickets are in Jira. Can Claude Code reach them?**
It can with the Model Context Protocol (MCP), an open standard that connects AI tools to external data sources. MCP lets Claude Code read Google Drive design docs, update Jira tickets, pull Slack data, or use custom tooling that you have built.

**Bug reports arrive in Slack. Can they go straight to Claude?**
On Team and Enterprise plans, mention `@Claude` in Slack with the bug report and a pull request comes back. That mention routes a task to Claude from team chat, which is different from using MCP to pull Slack data into Claude Code's work.